Which custom roles does the design team's group carry in your Claude Enterprise (claude.ai) organization? The answer comes from reading the group in the Admin API:

```
GET /v1/organizations/rbac_groups
GET /v1/organizations/rbac_groups/{rbac_group_id}
```

Either request shows attached custom roles, and a key with `read:rbac_groups` or `read:org_audit` can make it. Should the attachment turn out to be wrong, no API call fixes it; go to claude.ai organization settings (https://claude.ai/admin-settings), where attachments are managed.